**Q: Is there any guidance in Anthropic's plugin repos for creating lots of Zoom meetings without the event handling falling apart?**

Yes. The partner-built Zoom plugin in the GitHub repository anthropics/knowledge-work-plugins, a Claude plugin for planning, building and debugging Zoom integrations, ships a reference file on this problem. Inside the plugin it sits at `skills/general/references/distributed-meeting-fallback-architecture.md`, and its title is "Distributed Meeting Creation and Event Processing with Fallbacks". The file states its purpose in one line: "Use this architecture for high-volume meeting creation with resilient event processing." It lays out core design considerations, a reference topology of services, and TypeScript examples for creating meetings through Zoom's REST API and for taking in Zoom webhook events.